A veterinary clinic chain opens a claude.ai project for each new location study, and its developer labels those projects with budget codes once the study wraps up. The reports show almost nothing under those codes.

The labels are project tags, a Claude Enterprise feature whose Admin API is in beta for eligible organizations. A project tag counts in usage and cost reports only from the time it is set, so work done earlier isn't counted under it. The fix is to move the tagging step to kickoff, before anyone starts working in the project. In Python:

```python
import anthropic

client = anthropic.Anthropic()

client.beta.organization.apps.projects.tags.update(
    "claude_proj_01KGp4eZNug9ri4kE35RSppq",
    tags={"cost_code": "CC-4410"},
)
```

The SDK sends the `ce-project-tags-2026-10-09` beta header. A change can take some hours to reach reports, so a total that is missing right after the call doesn't show that the call failed.